`claude self-hosted-runner setup`, the guided setup for a Claude Code self-hosted environment (public beta on Team and Enterprise plans), has a sign-in requirement. Run it on a machine where you've signed in using an account that holds an Owner role:

```bash
claude auth login
claude self-hosted-runner setup
```

With only an API key or a third-party model provider, the interactive session does start, but its organization checks fail.